**Q: I assume the AWS Terraform module for Claude apps gateway builds the VPC and subnets for me, the way the GCP example sets up its network. Correct?**

A: No. Unlike the GCP example, the module in `examples/gateway/aws/terraform` of anthropics/claude-code creates no network. The VPC and private subnets are prerequisites that you already have and pass in as variables.

What it does provision matches sections 1–7 of the AWS walkthrough, ECS track:

- security groups
- task and execution IAM roles
- an ECR repository
- RDS for PostgreSQL in private subnets
- Secrets Manager secrets
- an ECS Fargate service behind an internal ALB (Application Load Balancer)